An internal IT help desk bot reaches Claude through Microsoft Foundry. Its developer saw a colleague's Claude API code keep model processing in the United States with a single request field, and she wonders whether pasting that field into her own calls would do the same job.

It would not. The field is `inference_geo`, which chooses where inference runs on the first-party Claude API, Claude Platform on AWS, and Claude Models on Google Cloud (Anthropic managed). On Claude in Microsoft Foundry, `inference_geo` is not applicable.

Foundry offers a different route. Deployments hosted on Azure can use the US Data Zone Standard deployment type, which keeps inference within the United States. The choice is therefore made through the type of deployment that the help desk bot uses. She should confirm that her deployment is hosted on Azure, since that is the condition for this option, and use US Data Zone Standard.